The Claude Sonnet 3.7 System Card contains performance and safety details for Claude Sonnet 3.7. Anthropic publishes it at https://www.anthropic.com/claude-3-7-sonnet-system-card. The word order of the URL differs from that of the title: the address places the version, `3-7`, ahead of the model name, `sonnet`, while the title puts Sonnet first and 3.7 second.